# Briefing: Learning About a Salesforce Org Without Writing SOQL

Several Salesforce REST endpoints answer common questions with no SOQL query. They are documented in the API reference of the salesforce-api skill in Anthropic's claude-tag-plugins repository.

**Which objects exist.** `GET /sobjects` is the global describe. It is lightweight and flags each object as `queryable`, `createable`, `updateable`, `deletable`, `custom` or `searchable`.

**What an object contains.** `GET /sobjects/{type}/describe` returns the full schema. Each entry in `fields[]` carries `type`, `length`, `createable`, `updateable`, `nillable`, `picklistValues`, `referenceTo` and `relationshipName`, and the response also holds `childRelationships[]` and `recordTypeInfos[]`. Because it is heavy, it should be cached.

**Which picklist values apply.** Describe returns the union of values, not scoped to any record type. `GET /ui-api/object-info/{type}/picklist-values/{recordTypeId}` scopes them to one record type, and `012000000000000AAA` identifies the master record type.

**What changed recently.** `GET /sobjects/{type}/deleted` and `GET /sobjects/{type}/updated` give the IDs deleted or updated within a window. The `start` and `end` parameters are ISO-8601 values no more than 30 days apart and no more than 30 days in the past.

**Where a keyword appears.** `GET /parameterizedSearch` is a simpler alternative to raw SOSL, the search language that `GET /search` takes in `q`. Its parameters are `q`, a repeatable `sobject`, `{Object}.fields`, `{Object}.where`, `{Object}.limit`, `in` (`ALL`/`NAME`/`EMAIL`/`PHONE`/`SIDEBAR`), `overallLimit` and `defaultLimit`. `GET /search/scopeOrder` supplies the user's pinned or frequently used objects as scope defaults, and `GET /search/suggestions` offers typeahead-style suggestions from `q` and `sobject`.